**If I follow the Linked billing launch process, can I ignore the Sign in with Claude rules, like the tester cap and the redirect URI restrictions?**

No. An OAuth app that offers both Sign in with Claude (beta) and Linked billing is tested and published through the Linked billing process, in place of the sign-in publishing steps. The sign-in rules remain in force for that app. The **Test users** list still holds up to 10 people, and a new non-local redirect URI on a live app still has to be on a proven domain.

Client type matters as well: only a confidential client, an app whose back end authenticates with a signed JWT or a client secret, can add Linked billing.